**Found a bug: my serializer silently dropped the `status` key from first results. The text still said "export in progress," so are those calls open?**

They're closed. On the Claude API, a first `tool_result` with no `status` is the call's final result, no matter what its `content` says. Each affected call has ended and accepts no late results (results sent afterward under the same `tool_use_id`).

Fix the serializer so that the first result carries `"status": "running"`:

```json
{
  "type": "tool_result",
  "tool_use_id": "toolu_01",
  "content": "Export started. The work is still running.",
  "status": "running"
}
```

Keep the wording as well, because a running result's `content` should say that the work is still running. The tool must be a custom tool that the request defines, and the request needs the wait tool in `tools`.